**Checking how much of my gateway cap is used**

*My company runs Claude Code through a Claude apps gateway with a spend cap. Where do I see how much I've used, and can my status line show it?*

Run `/usage` in Claude Code. It displays a **Spend limit** bar with the percentage of your cap used and when the cap resets. For the status line, Claude Code passes a `rate_limits.spend_limit` object in the input to your status line script.

Both displays need Claude Code v2.1.251 or later on your machine and v2.1.225 or later on the gateway server. Dollar amounts are a later addition that requires v2.1.284 or later on both your machine and the gateway server.